**Q: I'm new to Claude and can't find a feature in my work account that I read about. We have Claude Enterprise. Shouldn't everything be switched on for me?**

Not necessarily. With Claude for Work, the name for the Team and Enterprise plans, your organization decides which Claude services and features you can access in your account, and it may choose to limit certain functionality. A missing feature may therefore reflect a choice your organization made. The Primary Owner, the person your organization designated to manage Work accounts, can give guidance on any internal policies your organization has for using Claude for Work.